**Q: Can I set up OpenTelemetry lazily, say after my script has already sent a few Claude requests, and still count on those being traced?**

Don't rely on that. With the Anthropic Python SDK, the tracer provider must be registered before the first call that should be traced. Registering means passing the provider to `trace.set_tracer_provider()`. If the opening requests matter to you, move that line above them:

```python
trace.set_tracer_provider(provider)  # first

client = Anthropic()
client.messages.create(  # then the call to trace
    model="claude-opus-5-6",
    max_tokens=1024,
    messages=[{"role": "user", "content": "Hello, Claude"}],
)
```

Here `trace` comes from `opentelemetry`, `Anthropic` comes from `anthropic`, and `provider` is your `TracerProvider` with its span processor already added. Find the earliest Claude API call you care about and make sure registration runs ahead of it.